Within days to weeks of a launch, some metrics already move. A team can watch what share of eligible users try the feature (adoption rate), what share complete the core action (activation rate) and what share reach their goal (task completion rate). It can also track time to complete, error rate and feature usage frequency. These six fast-changing measures are what the write-spec skill of Anthropic's product-management plugin calls leading indicators.